**Who sends the invoice if we use Claude Managed Agents through Amazon Bedrock, and could we switch to another partner cloud later?**

AWS sends it. On Amazon Bedrock, AWS bills Claude Managed Agents sessions, and the rates Anthropic lists for Managed Agents, including $0.08 USD per session-hour of runtime, don't apply there. Don't use those figures to forecast Bedrock spend.

Switching is the harder part. Bedrock is the lone exception among partner-operated cloud platforms; the others do not offer Claude Managed Agents.

Keep Bedrock distinct from Claude Platform on AWS, which has its own arrangement: there, session token and runtime charges convert to Claude Consumption Units at the standard rate.